**Which role do I need in Claude to set up a customer-managed key from Google Cloud KMS?**

That depends on the product in which you're setting up customer-managed encryption keys (CMEK):

- **Claude Platform:** you must be an Organization Admin.
- **Claude Enterprise:** you must be an Owner or Primary Owner.
- **Claude Models on Google Cloud (Anthropic managed):** you need the `roles/claude.admin` IAM role instead of Organization Admin.

For Claude Models on Google Cloud (Anthropic managed), the Claude Platform prerequisites still apply, such as having a workspace that retains data, and so do the prerequisites that aren't tied to any one product. You also open the Claude Console from Google Cloud in that case.